**`GET /v1/sessions/$SESSION_ID/events` and the `page` parameter**

`GET https://api.anthropic.com/v1/sessions/$SESSION_ID/events` polls the events of a Claude Managed Agents session (beta `managed-agents-2026-04-01`). It is the alternative to streaming them as server-sent events. The listing is paginated, and the `page` query parameter fetches the next page, with a value such as `page_abc123`.

```bash
HEADERS=(
  -H "Content-Type: application/json"
  -H "x-api-key: $ANTHROPIC_API_KEY"
  -H "anthropic-version: 2026-10-21"
  -H "anthropic-beta: managed-agents-2026-04-01"
)

curl https://api.anthropic.com/v1/sessions/$SESSION_ID/events \
  "${HEADERS[@]}"

curl "https://api.anthropic.com/v1/sessions/$SESSION_ID/events?page=page_abc123" \
  "${HEADERS[@]}"
```